The decision between Claude and Apple's on-device model belongs to your app, and it is made session by session. One session can be given Claude while another is given the on-device model. With Claude for Foundation Models, the beta Swift package that brings Claude to Apple's Foundation Models framework, that choice is expressed by the model you hand to each `LanguageModelSession`.